**Decision guide: metadata extraction or standardized summaries from Claude?**

Five needs signal that an LLM (large language model) such as Claude suits legal summarization: efficient and affordable high-volume review, automated metadata extraction, clear and standardized summaries, precise citations, and faster legal research. Teams that manage contracts often hesitate between the second and the third.

**Choose metadata extraction if your goal is to find and organize.** Claude can extract and categorize items such as the parties involved, dates, contract terms and specific clauses. Once organized, a large document set becomes easier to search, analyze and manage. This route is especially useful for contract management, for compliance checks, and for creating a searchable database of legal information.

**Choose standardized summaries if your goal is to read and compare.** Claude can generate structured summaries that follow a format you set in advance. Legal professionals then grasp the key points of each document quickly and can compare one document with another. The gain is notable when the originals use complex legal language or technical jargon.

| Typical question | Capability |
| --- | --- |
| "Which contracts name this party?" | Metadata extraction |
| "How do these three agreements differ?" | Standardized summaries |

**Checking summaries across a set.** When Claude summarizes multiple documents, two success criteria deserve attention. Consistency means that each summary has the same structure and approach as the others. Conciseness means that each one is cut down to the essential points while important details survive.